**Q: We run Claude Code sessions on our own runners. Is there a way for them to use the connectors and allowed domains we already set up in Claude Tag?**

Yes, with a self-hosted Agent Proxy, which is in public beta. It is a proxy that you run in your own network, and it sits between the Claude Code sessions in your self-hosted environment and the services those sessions call. Once it is in place, sessions on your self-hosted runners can use the Claude Tag bundles on claude.ai that apply to them. A bundle is a named set of access, such as connectors and allowed domains, that you create in Claude Tag. A session gets only the bundles that apply to it, so creating a bundle doesn't hand it to every session.